One Google Cloud project at a payroll software vendor holds dozens of encryption keys. A developer adding a Claude-based help assistant must let Anthropic use one of them, and her first idea is to grant a role across the whole project.

Customer-managed encryption keys (CMEK) with Google Cloud KMS call for a narrower grant, scoped to the key itself and not to its key ring or project. Anthropic's service account, `anthropic-cmek-client-us@gcp-anthropic-cmek-clients.iam.gserviceaccount.com`, needs two roles on that key:

- Cloud KMS CryptoKey Encrypter/Decrypter (`roles/cloudkms.cryptoKeyEncrypterDecrypter`)
- Cloud KMS Viewer (`roles/cloudkms.viewer`)

On the key ring details page, she selects the checkbox next to the key, opens **Permissions**, and clicks **Grant access**. She checks that **Resource** shows the key, enters the service account under **New principals**, and picks the first role. **Add another role** supplies the second, and **Save** completes the grant.